A member of a Claude Enterprise organization can ask for a higher spend limit. Approving or denying that request through the Spend Limits API, or setting or clearing a per-user limit directly, calls for an Enterprise Admin API key with `write:spend_limits`. Checking which limit applies to each member and viewing members' increase requests calls for `read:spend_limits`.